**Q: I'm on Max. Did Claude profiles ever come to my plan, or are they still only for Ultra?**

They came to Max. Anthropic announced on December 15, 2026 that Claude profiles and usernames were available on Max plans as well as Ultra plans, so Max subscribers could set up a profile of their own. A Claude profile is a page on claude.ai, tied to a unique @name, where you share your artifacts. The December 15, 2026 announcement listed the feature as a beta on both Max and Ultra.